**Claude Tag's welcome message**

The welcome message is the introduction Claude posts when a Slack member first opens a direct message with it in Claude Tag. It suggests a few public channels, and each suggestion carries an **Add to channel** button. Selecting the button makes Claude join that channel. Claude performs the join with its own `channels:join` permission, so Slack's audit log shows the Claude app joining and records no inviter.